**`config.py` in the Claude in Office Python bootstrap server**

`config.py` is the customization file of the Python bootstrap reference server for Claude in Office, published in Anthropic's anthropics/financial-services repository. According to the README, everything you need to change lives there, and `app.py` "should not need edits." The README names one exception. If your Entra tenant does not emit a `groups` claim in its tokens, you swap the `groups = ...` line in `app.py` for another way of finding group membership.